Turning a Word document into a set of PowerPoint slides, writing a memo in Word from workbook data, refreshing a slide's chart with newer Excel figures, filling a spreadsheet with content read from a deck, and moving model numbers onto a slide or into a memo all involve one app as the origin and another as the target. With the files open in Excel, PowerPoint, and Word, these are typical jobs for the Claude add-ins' cross-app mode in Microsoft 365.